A blank rectangle shows up in the chat where Tomás expected his recipe carousel, and the main console reports no error. He builds cooking tools as a freelancer and cannot tell what broke.

The `build-mcp-app` skill in Anthropic's `mcp-server-dev` plugin names CSP (Content Security Policy) violations as the #1 reason widgets silently fail. A widget is an interactive component that an MCP server serves for display in chat, and it runs in a sandboxed iframe. The skill's advice is to open the iframe's own devtools console and to consult `references/iframe-sandbox.md`.

That file covers CSP and sandbox constraints, the bundle-inlining pattern, image handling and host theming. One constraint Tomás should check first: external origins are blocked by default, and a UI resource declares them under `_meta.ui` with `csp.{connectDomains, resourceDomains, baseUriDomains}`. The skill also notes that `frameDomains` is currently restricted in Claude.